**After I change a member's role with the Claude API, what comes back? I'm writing the code that parses the response.**

The beta Update User endpoint (`POST /v1/organizations/users/{user_id}`) returns a `BetaOrganizationUser` object, which describes the member. The example 200 response shows six fields: `id`, `added_at` (a timestamp), `email`, `name`, `role` and `type`, with `type` set to `"user"`.

```json
{
  "id": "user_01WxYzAbCdEfGhJkMnPqRsTu",
  "added_at": "2024-10-30T23:58:27.427722Z",
  "email": "user@example.com",
  "name": "Jane Doe",
  "role": "admin",
  "type": "user"
}
```

This sample shows `"role": "admin"`, but for Console and API organizations the `admin` role cannot be assigned through the API.